**We're on AWS and haven't settled on how we'll access Claude there. Is the troubleshooting advice for refusals and fallback only for the first-party API?**

No, it's broader than that. Claude's refusals and fallback troubleshooting guidance names seven platforms, each marked stable, and three of them are AWS options:

- Amazon Bedrock
- Amazon Bedrock (bedrock-runtime)
- Claude Platform on AWS

The remaining four are:

- Claude API
- Claude Models on Google Cloud (Anthropic managed)
- Claude Models on Google Cloud (Google managed)
- Microsoft Foundry

Amazon Bedrock and its bedrock-runtime variant appear as separate entries, as do the two Google Cloud offerings. A refusal here means a request that Claude declines, and fallback means retrying it on another model.